**Q: We call Claude Fable 5 through Amazon Bedrock, not Anthropic's own platform. I figured that Anthropic's special rules for that model wouldn't reach us there. Do they?**

They do. Claude Fable 5 is a Covered Model, one that Anthropic has designated for additional safeguards, and Covered Model policies follow the model. Once a model is designated, its data handling, privacy, and access policies take effect on every surface where it is offered.

That includes the Claude apps and Claude Platform, and it also includes third-party cloud platforms: Amazon Bedrock, Google Cloud Agent Platform, and Microsoft Foundry. Moving a Claude Fable 5 workload from one of these to another doesn't take it outside the policies.